The federated `client_credentials` grant is what an Azure Kubernetes Service (AKS) workload uses to turn its Kubernetes token into a Microsoft Entra token on the Entra-mediated Workload Identity Federation path to the Claude API. The input is the service account token in the file named by `AZURE_FEDERATED_TOKEN_FILE`, which the cluster's OIDC issuer signed and Entra did not. The workload redeems it at `https://login.microsoftonline.com/<TENANT_ID>/oauth2/v2.0/token`, receives an Entra-issued access token, and passes that access token to the Anthropic SDK as the identity token.